**`allowedEgressHosts` covers more than Web Fetch**

`allowedEgressHosts`, the egress allowlist of Claude Desktop on third-party (3P), governs network activity inside the sandbox as well as the Web Fetch tool. Commands such as `curl` or `pip install` run from the agent's shell fall under it. If a shell command or a Claude Code HTTP hook calls your gateway, your inference provider, your OTLP collector, or `api.anthropic.com`, that host needs its own entry in the list, for example:

```json
["api.anthropic.com"]
```